Developers can customize Claude Code at the user level or the project level with skills, agents, hooks, and MCP servers. An organization that wants customizations from those two sources blocked can do so in managed settings, the policy layer its administrators deploy. Locking skills carries an extra consequence, since skills that developers turned on at claude.ai no longer sync either. The key behind this lockdown is `strictPluginOnlyCustomization`.